Kwame's team lead hands him a ticket for their survey tool: the OAuth app now exists in the Claude Console, so make the Claude login work for people who add the connector. He wonders which codebase to open and what counts as done.

The sign-in code for signing in with Claude (beta, for remote connectors with a Verified listing) belongs on the authorization server. Kwame has two jobs there. He adds a Claude button, which is required on the login page because people who signed up with Claude have no password with the product. He also handles Claude's request, which carries the extra parameter `idp_hint=claude` when a person selects **Continue with Claude**. With both in place, he tries the flow on a test server before he deploys to the authorization server that the listing uses.